**How to move side work out of your main Claude Code conversation**

Start by deciding what the side work needs to know and whether it needs an agent at all.

1. **If it is one shell command, run it as a background bash command.** The command runs without blocking the conversation, and no agent is spawned.

2. **If it is a noisy task that can start fresh, use a subagent.** A subagent works inside your session but in its own context, then returns a summary to the conversation that spawned it. Search results, logs, and file contents you won't reference again stay out of the main conversation.

3. **If the task depends on what you have already discussed, fork a subagent.** A forked subagent inherits your full conversation context instead of starting fresh. Start one with:

   ```text
   /subtask
   ```

   Claude also spawns forked subagents itself where fork mode is on. Forking is a way to spawn a subagent and isn't a separate surface.

4. **If you want a whole second session, copy this one.** The following command copies the entire session into a new background session that runs alongside the original:

   ```text
   /fork
   ```

5. **If the work should recur, use a cloud scheduled task.** It runs a session on a schedule in the cloud, which is a different thing from running in parallel on your machine.

The commands in steps 3 and 4 depend on agent view, the research-preview screen for background sessions. With agent view turned off, `/fork` becomes the command for a forked subagent, and `/subtask` isn't available.